**`stream.attachVideo()`, `startVideo()` and `startAudio()`**

`stream.attachVideo()` renders a user's video in the Zoom Video SDK for Web. It takes a user ID and a quality such as `VideoQuality.Video_360P`, and returns an element that the app appends to the DOM. `stream.startVideo()` and `stream.startAudio()` start the user's own media. The Zoom plugin's video-sdk skill in Anthropic's knowledge-work-plugins repository reads the local user's ID from `client.getCurrentUserInfo().userId`.

```javascript
await stream.startVideo();
await stream.startAudio();

const videoElement = await stream.attachVideo(userId, VideoQuality.Video_360P);
container.appendChild(videoElement);
```